**What counts as a connector**

Marcus has just taken over administration of his architecture studio's Claude Enterprise organization. He finds outside services hooked up that he never set up himself and wonders what they are and how they got there.

In the Claude Connectors API, each of these is a Connector: a remote MCP server that the organization has added for its members. There are four routes in. Someone can add it from the connector directory in claude.ai, enter it as a custom connector by URL, or approve a Connector Request, and Anthropic can also add one.

To see them, Marcus calls `GET /v1/organizations/connectors` with the header `anthropic-beta: ce-connectors-2026-09-16`; the `created_by` field on each result shows who added it. The Connectors API is in beta, for Claude Enterprise organizations only, and is unavailable to Claude Platform (Claude Console) organizations and to organizations with HIPAA readiness enabled.